An engineer who tuned a Claude-powered SQL helper for a marketing analytics team must hand over a summary that a director can read in two minutes. Her draft is a wall of chronological notes.

The eval hill-climbing workflow for Claude apps (run a fixed eval, change the app, repeat) fixes the layout of the final `narrative.md`. The final status table stays at the top of the file. Beneath it comes a four-part executive summary:

- **Recommended change**
- **Versus baseline**
- **Why trust this**
- **What else was tried**

She rewrites the file into that shape one last time when the loop ends, after setting the codebase to the version that won on test. She then regenerates `report.html`, which carries the per-case detail that the summary leaves out.